A pattern such as `"database.*query|query.*database"` finds tools whichever order the two words appear in. Claude 4.5 and later models build patterns like this themselves when a Claude API request gives them the pattern-based form of the tool search tool, the server-side feature that discovers and loads tool definitions on demand. Developers select that form, the regex variant, with the type `tool_search_tool_regex_20251119`, as in this Python entry for the `tools` list:

```python
{"type": "tool_search_tool_regex_20251119", "name": "tool_search_tool_regex"}
```